A museum is building a tool that drafts audio-tour scripts, with one helper agent per gallery. Each helper's prompt says "ask the senior model if a date looks doubtful," yet no helper ever gets a second opinion.

In Claude Managed Agents (beta), that senior model is the advisor, a model enabled in the agent's `multiagent` block for mid-turn guidance. Access to it belongs to the session's primary thread alone. The gallery helpers are subagents, and subagents can't consult it.

The advisor is not a subagent either. It is absent from what the agent's `list_agents` tool shows, and `send_to_agent`, the tool for sending a subagent a follow-up message, has no route to it. The fix is to have each helper include its doubts in its report, and to put the instruction about consulting the advisor in the main agent's system prompt.